A redlined Word file passes its check when the old wording is gone, the new wording is present, and nothing else has changed by accident. Claude tests the first two conditions by turning the packed document into markdown and searching it:

```bash
pandoc --track-changes=all reviewed-document.docx -o verification.md
grep "original phrase" verification.md  # Should NOT find it
grep "replacement phrase" verification.md  # Should find it
```

This comprehensive check is the "Final verification" step of the docx skill in the resume-generator demo of anthropics/claude-agent-sdk-demos.